**I'm new to running self-hosted Claude Managed Agents on Docker Compose. Which logs should I look at when something breaks?**

Two logs matter, and they cover different stages. The migration log records the database schema change that runs before your servers start. The server log picks up from there and shows what happens afterward.

With Docker Compose, one command prints both. Run it from the Compose directory, meaning the one that holds `docker-compose.yml`:

```bash
docker compose logs migrate cma-server
```

For trouble with the schema change during startup, read the `migrate` output. For anything that happens later, the `cma-server` output is the part to read.